**Our gateway chokes on `defer_loading`. Will developers' Claude Code sessions break until we fix it?**

On Claude Code v2.1.305 or later, they keep working. After a `400` or `422` that names tool search, or whose cause Claude Code doesn't recognize, it resends the request without the `defer_loading` fields and `tool_reference` blocks that MCP tool search uses. Once that retry succeeds, the rest of the conversation omits them too.

Developers then get their MCP tools loaded upfront, and the LLM gateway needs no change for that. Expect some noise in your logs: when Claude Code tries tool search again, the gateway can see another rejected request followed by its retry.